For orientation on the physical quality of a designed interface, the thresholds reference of the binder-gauntlet skill offers four numbers. Shape complementarity should exceed 0.60, interface H-bonds should number more than 3, unsatisfied buried polar atoms at the interface should be fewer than 4, and surface hydrophobicity of the binder should stay under 35 %. Whether each boundary value itself passes has to be confirmed in `default_filters.json` before the figures are cited as exact. They are BindCraft's defaults, taken from the methods of Pacesa et al. 2025.